A quick card drill in the middle of a chat is a different need from running a full spaced-repetition (SRS) system, and students who want Anki are told to go and use Anki. For the chat case, simple Leitner-style buckets that sort cards by stage are described as sufficient for studying and easy to keep up. That modest self-description comes from the flashcards skill, part of the law-student plugin in the anthropics/claude-for-legal repository.